At a small biotech company, a scientist has a promising result from an in-house drug treatment experiment. Before presenting it, he wants to check whether publicly available data from other groups points the same way, and he wonders which part of his Claude setup fits that job.

The GEO/SRA data acquisition workflow, found in the nextflow-development skill of Anthropic's bio-research plugin, is intended for this case. Its guide names three uses: "Reanalyzing published datasets, validating findings, or comparing results against public cohorts." His goal falls under the second and third. The workflow downloads raw sequencing data from NCBI GEO/SRA and prepares it for nf-core pipelines, so the public study can be processed from its raw reads. The guide's own example request is "Find differentially expressed genes in GSE309891 (drug-treated vs control)", and he could phrase a similar request with the accession of the cohort he wants to compare against.